Two consecutive Claude Messages API requests that list the same Agent Skills do not share an environment by default. The code execution environment where Skills run is isolated, and each request is given a newly created container. Listing identical Skills does not change that. The exception is a request that points at a container that already exists, which it does by specifying an existing container ID.